Eligibility is the first check in the go/no-go reference of the grant-rfp-writer skill, part of Anthropic's Small Business plugin. Its items are hard stops, and any single miss ends the bid. There are six: entity type; registration status (SAM.gov active and unexpired, UEI issued, state charity registration current); certification requirements, meaning a set-aside for 8(a), HUBZone, WOSB, SDVOSB or small business; the size standard for the stated NAICS; geography; and prior award status, since some programs exclude current or recent grantees.